**How Claude Code detects a dead terminal host on Linux and WSL**

Every few seconds, Claude Code's background service on Linux and WSL looks at the host process that runs each background session's terminal. The condition it watches for is a process that has already exited while its connection to the service stayed open. A session in that state gets marked failed, and its row in agent view reads `terminal host process died — press Enter to restart`.